Anthropic's content reporting form takes reports about content in Claude outputs or in shared Claude content. It is applicable to all content types. The form is for content that the reporter believes violates Anthropic's usage policies or local laws and should be removed or restricted. Copyright and trademark disputes are handled differently: Anthropic provides separate instructions for those, and they are the ones to follow for such disputes.